**Fork mode and waiting for subagents in Claude Code**

Fork mode, which lets Claude start a fork (a subagent inheriting the full conversation) on its own in Claude Code, has a second effect. While it is on, Claude can't wait for a subagent. The one exception is the `web-fetch` subagent, which Claude can still wait for. This limit applies to interactive terminal, VS Code, and desktop sessions on your machine. Setting `CLAUDE_CODE_FORK_SUBAGENT` to `0` turns fork mode off.